**No separate install, even behind a proxy**

Hana looks after laptops at a university research lab, where web traffic goes through a proxy. She expected to package and install GitHub software on every machine before Claude could read the lab's repositories.

That work is unnecessary. Claude Desktop on third-party inference includes a built-in copy of github-mcp-server, called the local connector, and runs it as a local process when a `managedMcpServers` entry sets `server` to `github`:

```json
{
  "name": "GitHub",
  "server": "github",
  "clientId": "OAUTH_APP_CLIENT_ID"
}
```

The required fields are `server` and `name`, a unique display name that users see in connector settings. `clientId` is also required before version 20.10192.0. From the device, the server calls github.com, a GitHub Enterprise Cloud tenant on `ghe.com`, or a GitHub Enterprise Server instance. Its calls use the proxy that the app resolves for the host serving the GitHub API.